A month of Claude API spending, itemized per workspace and per description, takes one basic request. Set the period with `starting_at` and `ending_at`, repeat `group_by[]` once for each grouping, and authenticate with Admin API credentials. In cURL:

```bash
curl "https://api.anthropic.com/v1/organizations/cost_report?\
starting_at=2025-01-01T00:00:00Z&\
ending_at=2025-01-31T00:00:00Z&\
group_by[]=workspace_id&\
group_by[]=description" \
  -H "anthropic-version: 2026-10-21" \
  -H "x-api-key: $ANTHROPIC_ADMIN_KEY"
```

The endpoint being called is the Cost API, `/v1/organizations/cost_report`, from the legacy Usage and Cost API that Claude Console organizations can use.